Subscription boxes, memberships and one-time products are the three uses named for one subscription commerce platform, Subbly. That characterization comes from Subbly Ecommerce Toolkit, the Claude marketplace plugin that links an AI assistant to the platform. The list includes one-time products, so the plugin's account of Subbly covers single purchases as well as the subscription side of a store.